**Reading auto-recharge amounts from a Claude compliance activity**

Two numbers can appear when the Claude Compliance API logs an auto-recharge settings update for an API prepaid organization: the threshold that sets off a recharge and the target recharge amount. The API reports them in minor units, and either one may be absent or null. In the `prepaid_auto_recharge_updated` activity returned by `GET /v1/compliance/activities`, the trigger level is found in `threshold_amount` and the target in `target_amount`.